**Roadmaps, CRM, hiring and OKRs on one platform**

Product roadmaps, customer feedback, a sales CRM, hiring, OKRs and client projects are all kinds of work that one modular platform says its customers manage on it. The organizations doing so, by that platform's account, include startups, agencies, enterprises and non-profits. This claim comes from Fibery, in the listing for its plugin in the Claude marketplace.